Does a transcript collector need a second data path when employees build recurring jobs in Claude's newer combined interface? A developer at a furniture e-commerce company asks this after merchandisers start scheduling product-description drafts there. For now, he has them email him the results.

The email step can go. Those jobs are Cowork scheduled tasks created in the unified Claude experience, and the Compliance API covers them. The remote session list, which returns sessions that run in Anthropic-managed cloud environments, includes their cloud runs just as it includes runs of other Cowork scheduled tasks. His Claude Enterprise organization's Compliance Access Key needs the `read:compliance_user_data` scope.

Two exceptions matter. A task to which a user adds a repository, GitHub event trigger, or API trigger is a Claude Code cloud scheduled task, and most of its runs are not returned. Deleting any task also deletes its sessions, beyond recovery through the Compliance API.